**`cargo run` works and Claude answered my Rust program. I'm tempted to jump straight to tools and structured outputs. Bad idea?**

Hold off briefly and learn the Messages API patterns first, because you'll use them in every Claude integration you write. The core ones include multi-turn conversations, system prompts and stop reasons, and Anthropic's "Using the Messages API" guide teaches them.

A quickstart request in the Claude Rust SDK sends one user message:

```rust
let params = MessageCreateParams::builder()
    .model(Model::ClaudeOpus5_6)
    .max_tokens(1000)
    .messages([question])
    .build();
let message = client.messages().create(params).await?;
```

In this code, `question` is a single `MessageParam::user(...)` value. That covers one exchange. When the core patterns feel comfortable, move on to the Features overview, which is where tools, structured outputs and context management are cataloged.